Mid-debugging, a campsite-booking developer ends a worker with `kill -9`. The agent had just reported saving a note about pitch sizes. The note is absent from later sessions' long-term notes, and the next job on that machine fails.

Both symptoms follow from how Claude Managed Agents (beta) handles memory stores in self-hosted sandboxes. The `write` and `edit` tools change only the local copy of a memory. The worker uploads it at its next sync, and an SDK worker also uploads when the session goes idle. A killed worker runs no teardown, so unsynced edits are lost.

The store directories under `/mnt/memory/` also stay behind, and a worker fails a work item if anything already exists at a store's path. A graceful stop avoids both problems, because it uploads new and changed files and removes the directories.